**A more urgent bug turns up while the agent is working**

You learn about a bug on line 42 while a Claude Managed Agents (beta) agent is occupied with another job. Switching it over takes two events in order: one that halts the current turn and one that describes the replacement task. After the halted turn ends, the agent begins a new turn from your description. The halting event is `{"type": "user.interrupt"}`, and the task travels in a `user.message`, as this Python SDK example shows:

```python
client.beta.sessions.events.send(session.id, events=[{"type": "user.interrupt"}, {"type": "user.message", "content": [{"type": "text", "text": "Instead, focus on fixing the bug in line 42."}]}])
```